An open-source volunteer, Hana, has a new laptop and a fresh clone of a documentation project. The project's settings switch on a Claude Code plugin that she needs to install, but her machine has never fetched the catalog it comes from, and she doesn't know where that catalog lives.

In Claude Code that catalog is a plugin marketplace, and it must be added to her machine before the plugin is installed. Its source can be found in the `extraKnownMarketplaces` setting of the project's `.claude/settings.json`. Hana can also ask the project's maintainer for it. She adds the marketplace with `claude plugin marketplace add`, then installs from a shell in the project, using the plugin's key in `enabledPlugins`:

```shell
claude plugin install <name>@<marketplace> --scope project
```

Running `/reload-plugins` or starting a new session then loads the plugin.